Amara, an operations engineer at a game studio, moves a prompt-free asset-cleanup agent from her Mac account to a Linux build machine. There the job runs as root, and the agent fails at startup.

Her agent is built on the Claude Agent SDK and uses the `bypassPermissions` permission mode, which auto-approves tool uses without prompting, apart from the actions that no mode auto-approves. On Linux and macOS, this mode should be used as a non-root user to avoid a startup failure. Amara changes the job so that an ordinary user account launches the agent, and she leaves the mode setting as it is: `permission_mode="bypassPermissions"` in Python or `permissionMode: "bypassPermissions"` in TypeScript.

Because Claude has full system access in this mode, she keeps it to a controlled environment where she trusts all possible operations.